# Questions and Answers: Which Tokens and Scopes Belong Where in MCP

These answers follow the Model Context Protocol (MCP) authorization specification, version 2026-07-28, for HTTP-based transports. Three parties are involved: the MCP client, the MCP server (the protected resource) and the authorization server that issues tokens.

**Can a client reuse a token from some other issuer with an MCP server?**
No. The only tokens a client may send to an MCP server are those issued by that server's authorization server.

**May an MCP server take in a token meant for another service and forward it?**
It may not. A server MUST accept only tokens valid for its own resources, and accepting or transiting any other token is prohibited.

**Who asks for `offline_access`?**
The client does, optionally. A client that wants refresh tokens MAY add `offline_access` to `scope` in its authorization and token requests when the authorization server's metadata has it in `scopes_supported`.

**Should an MCP server advertise `offline_access` to help clients?**
It SHOULD NOT. The value stays out of the `WWW-Authenticate` scope and out of `scopes_supported` in the server's Protected Resource Metadata, because refresh tokens are not a requirement of the resource. The field name `scopes_supported` therefore occurs in two documents, and the one a client consults for `offline_access` is the authorization server's metadata.

**What else does a client do to obtain refresh tokens?**
It SHOULD list `refresh_token` among the `grant_types` in its client metadata. This guidance covers both OAuth and OpenID Connect.

**Is a refresh token then guaranteed?**
No. Issuance is at the authorization server's discretion, and clients MUST NOT count on it.

**How must an issued refresh token be treated?**
The client MUST keep it confidential when transmitting and when storing it, per OAuth 2.1 Section 4.3.